Say your team runs an MCP server at `mcp.internal.example.com`, and that name resolves to a private address. A self-hosted Claude Managed Agents server first needs the host in `mcp.allowed_hostnames` to connect to it. The host also has to be named among the allowed hostnames that can resolve to a private address. That second list starts with no default, can't come from an environment variable, and is written in the server's YAML settings file as `mcp.private_hostnames`.